**Q: A coworker told me I can pull down the content of a skill version with the Anthropic TypeScript SDK, but `client.skills.versions` has no such method. Were they wrong?**

Your coworker was right, but the method is in the beta namespace. The non-beta `client.skills.versions` has `create`, `retrieve`, `list` and `delete`, with no `download`.

Use `client.beta.skills.versions.download`. Its first argument is the `version`, not the skill ID, followed by a params object. It calls GET /v1/skills/{skill_id}/versions/{version}/content and returns a `Response`. By contrast, the beta `retrieve` method on the same resource returns a `BetaSkillVersion` object.

```ts
client.beta.skills.versions.download(version, { ...params }); // -> Response
```